**How a Plugin with an MCP server or CLI is classified**

A Plugin version that declares an MCP server, a CLI, or anything counted as one is labeled `remote` by the Plugins API. Versions that are not `remote` may be `privileged`, and those meeting neither definition are `contained`; an unclassified version gets `null`. The label applies to the version claude.ai serves to members and is found in the Plugin object's `reach` field. Only Claude Enterprise organizations can use this API, and Claude Console and HIPAA-readiness organizations cannot.